**Q: I'm writing my first eval for the skill-creator plugin. I assume every entry has to list input files, along with a prompt and so on?**

Input files are optional. In skill-creator (from Anthropic's `anthropics/claude-plugins-official` repository), each entry in the `evals` array of `evals.json` has these fields:

- `id`: a unique integer identifier.
- `prompt`: the task to execute.
- `expected_output`: a human-readable description of success.
- `files`: an optional list of input file paths, relative to the skill root.
- `expectations`: a list of verifiable statements.

```json
{
  "id": 1,
  "prompt": "User's example prompt",
  "expected_output": "Description of expected result",
  "files": ["evals/files/sample1.pdf"],
  "expectations": [
    "The output includes X",
    "The skill used script Y"
  ]
}
```

The two sample expectations show that a statement can concern the output itself ("The output includes X") or how the skill worked ("The skill used script Y").